**Q: Low-level `client.post(...)` with `cast_to=httpx.Response`. Still right on `anthropic` Python 1.x?**

The class involved is now the `httpx2` one. In `anthropic` Python SDK 1.x, the HTTP layer is `httpx2`, the maintained fork of `httpx`, and `cast_to` on the low-level `client.get/post/...` methods deals in `httpx2.Response`. Write the argument as `cast_to=httpx2.Response` after adding `import httpx2`.

The response object has the same attributes as the old `httpx.Response`, so the code that reads from it can stay. Update any `isinstance` check or annotation on that result too. If the module uses `httpx` only for the SDK, changing its import to `import httpx2 as httpx` lets you keep the spelling `cast_to=httpx.Response`, since that name then refers to `httpx2.Response`.